**`ComponentContext` (Claude Agent SDK email agent demo, proposed)**

`ComponentContext` is a TypeScript interface intended for a component's backend operations in the undated UI state proposal for the Claude Agent SDK email agent demo. It offers `uiState` for reading and writing stored state, `triggerAction` for running an action by template ID, `notify` for messages with an optional type, and `log` for messages with optional data.

```typescript
interface ComponentContext {
  uiState: {
    get<T>(stateId: string): Promise<T | null>;
    set<T>(stateId: string, data: T): Promise<void>;
  };
  triggerAction: (templateId: string, params: Record<string, unknown>) => Promise<ActionResult>;
  notify: (message: string, type?: 'info' | 'success' | 'warning' | 'error') => void;
  log: (message: string, data?: Record<string, unknown>) => void;
}
```